**Why nothing carries over after a normal response**

Suppose an application on Amazon Bedrock asks Claude to summarize a long text and receives the summary. The tokenization, the embeddings and the added context that Claude computed for that text are discarded as soon as the response is returned. This throwaway behavior is what happens when prompt caching is not in use. Prompt caching is the feature that saves this computational work so that it can be reused.